The capability-first approach to choosing a model on Claude Platform starts with a highly capable model and optimizes for efficiency afterward. A developer implements with Claude Opus 5.6, optimizes prompts using the prompting guidance for Claude Opus 5.6, and evaluates whether performance meets requirements. As the workflow is refined, the developer tries a more efficient model or a lower level of effort, the parameter that trades intelligence for speed and cost.